`tool_choice` is restricted when a Claude Platform request uses extended thinking, the deprecated `"enabled"` thinking type with a `budget_tokens` budget. Only the values `auto` and `none` are supported. The sampling parameters `temperature`, `top_p`, and `top_k` are affected too: all three are limited while thinking is on. The thinking configuration documentation describes those sampling limits.